**Q: My MCP server runs over STDIO, so I treat everything arriving at one process as a single user session. That's safe, isn't it?**

That assumption is wrong under the Model Context Protocol (MCP) specification 2026-07-28. An open connection, such as a STDIO process, is not a conversation or session. Clients may interleave unrelated requests on the same transport, so two consecutive messages to your process can belong to different conversations.

A server must not treat connection identity or process identity as a proxy for conversation or session continuity. MCP is stateless: context such as capabilities, protocol version and client identity comes in each request's `_meta` metadata field, and state that spans requests MUST be referenced by an explicit identifier that the client passes each time.